**If I report a security bug in a Tier 1 MCP SDK, how fast are the maintainers supposed to react?**

Two deadlines apply under SEP-1730, the Model Context Protocol (MCP) proposal created on 2025-10-29 that sets out SDK tiers. Maintainers of a Tier 1 ("fully supported") SDK must acknowledge and triage issues within two business days. Security bugs and critical bugs must be resolved within seven days. Only the first deadline is stated in business days, and the seven-day resolution deadline covers security and critical bugs, not every issue that gets filed.

Tier 1 maintenance has a third requirement that is not about timing: the stable release and the SDK's versioning must be clearly documented.